**Q: For the Claude Cookbook zoom tool, does Claude pass fractions of the image, like 0.0 to 1.0, or a corner plus width and height?**

Neither. The Python zoom tool takes four integers that mark the edges of a rectangle, plus an optional image index:

```python
@beta_tool
def zoom(x1: int, y1: int, x2: int, y2: int, image_index: int = 0) -> list:
```

The coordinates are absolute pixels in the image as Claude sees it, meaning the pre-resized copy sent in the request, with the origin at the top-left corner. `x1` is the left edge, `y1` the top, `x2` the right and `y2` the bottom. `x2` must be greater than `x1`, and `y2` must be greater than `y1`. `image_index` defaults to 0, the first image. The `@beta_tool` decorator from the Anthropic Python SDK builds the schema from this signature and the docstring.